**Letter to a Java developer joining the project**

Dear colleague,

Your first ticket connects our Java service to Claude Models on Google Cloud (Anthropic managed), so here is the background. Anthropic runs this Claude API, and we reach it through our Google Cloud project. In practice you authenticate with Google credentials, access is controlled in Google Cloud IAM, and usage appears on our Google Cloud Marketplace bill.

The build needs two artifacts, `com.anthropic:anthropic-java` and `com.anthropic:anthropic-java-google-cloud`. Pin both to the same version, and make it the latest one. The client is assembled by handing `GoogleCloudBackend`, found in `com.anthropic.googlecloud.backends`, to the builder:

```java
AnthropicOkHttpClient.builder().backend(GoogleCloudBackend.fromEnv()).build()
```

Most of what you know from the Claude API carries over. Requests have the same bodies, streaming and responses work the same way, and the headers `anthropic-version` and `anthropic-beta` are unchanged. Our configuration names `claude-opus-5-6`, the same ID that the Claude API uses; resist any urge to add a prefix or an `@` date separator, since this platform uses neither. What differs is the URL, which the client builds, so leave endpoints out of the code.

Two cautions before you bump dependencies. The Google Cloud clients are still in beta. Also, the newest major SDK versions send API version `2026-10-21`, under which some requests written for older versions are rejected. We take the latest release regardless, and we retest our older request paths when we do.

Welcome aboard.